A backend engineer named Tobias wants his GitHub repository to show who still owes an approval on each pull request. He has written the rules, saved them in a `docs` folder on a feature branch, and wonders why nothing has changed.

The feature he is after is Claude Approvals, a check on GitHub pull requests that reports who still has to approve, and it turns on through a file in one specific place. Tobias has to commit his policy file, which sets who has to approve a pull request, at this path in the repository's root, on the repository's default branch:

```
.claude/approvals.yml
```

He should let whoever watches the team's spending know before that merge. Once the file is on the default branch, Claude Approvals can start billing, and the model runs that a policy starts are paid for with his Claude organization's usage credits.